A vending-machine operator's engineer opens the company's certificate system to prepare claude.ai's connection to a stock-level server. An existing root that several teams request certificates from is right there in the list.

With "Your own server certificate" for a Claude Enterprise MCP tunnel, that shared root is the wrong pick. The certificate authority (CA) must be dedicated to the tunnel. The risk involves the connect token, the credential stored in the `tunnel-connect` Secret. Anyone who holds a connect token and can get a certificate for your tunnel domain from your CA can impersonate your proxy.

The engineer creates a new self-signed root CA in the certificate system, makes sure it meets all the CA certificate requirements for MCP tunnels, and saves its certificate as `ca.crt`. An Owner then helps add that CA to the tunnel.